# Self-check: find the fault in each computer use reply

In each exercise, `claude-opus-5-6` has sent `tool_use` blocks from the `computer_toolset_20260801` toolset on the Claude Messages API, and an application answers with `tool_result` blocks.

**1.** The model called `left_click`. The reply:

```json
{
  "type": "tool_result",
  "tool_use_id": "toolu_01HqCF3nJ4Vzr8sTkPZ2wxYA",
  "content": [{ "type": "text", "text": "OK" }]
}
```

*Answer:* The field `"toolset_name": "computer"` is absent, so the result is rejected. A value naming a different toolset from the call would be rejected too.

**2.** One response held `left_click`, `type` and `screenshot`. The next `user` message contains a single result, for the click.

*Answer:* Two blocks are unanswered, which produces an `invalid_request_error`. All three results must be in that message, each paired to its call by `tool_use_id`. A loop that reads only the first block fails this way on its next call.

**3.** An application replies `OK` to `zoom` and to `cursor_position`.

*Answer:* Both replies are wrong. `cursor_position` should report the coordinates as text. `zoom`, like `screenshot`, returns an image block:

```json
{
  "type": "image",
  "source": { "type": "base64", "media_type": "image/png", "data": "iVBORw0KGgo..." }
}
```

Short text such as `OK` is sufficient for the other member tools, including `left_click` and `type`.

**4.** A click failed at the start of a three-action response. The two later actions were not run and were answered with `"is_error": true`, `"toolset_name": "computer"` and the content `Skipped`.

*Answer:* Not running them was correct, and so were both fields. The content must be exactly `Not executed: an earlier computer action in this turn failed.` That sentence is specific to computer use; the browser use tool defines a separate halt text.